**Timeline: one morning of prompt cache activity on the Claude Messages API**

Two services call `claude-opus-5-6` with the default 5-minute cache. The document service marks a system message that holds a large report with `cache_control`. The tool service marks its tool definitions. Both log the `usage` object from each response.

**09:00, document service.** Nothing is cached yet. `cache_creation_input_tokens` covers the whole system message including the report, `cache_read_input_tokens` is 0, and `input_tokens` covers only the user message.

**09:01, tool service.** This is its first request, so `cache_creation_input_tokens` reflects the token count of all tool definitions.

**09:02, document service.** A second question arrives within the cache lifetime. `cache_creation_input_tokens` drops to 0, `cache_read_input_tokens` equals the entire cached system message, and `input_tokens` again counts just the user message.

**09:03, tool service.** The tool definition tokens written two minutes earlier now appear under `cache_read_input_tokens`.

**09:04 onward.** Traffic stops for half an hour, which is longer than the entries live. The team considers pre-warming, a request with `max_tokens: 0` that writes the cache without generating a reply. A single pre-warm would not cover the gap, because the cache TTL (time to live) applies to pre-warmed entries as well. Keeping the 5-minute cache warm takes a new pre-warm request at least every 5 minutes. Since users of these services often leave longer gaps between requests, the team chooses the 1-hour cache duration instead.